Keeping Claude Code's file tools inside a project takes one setting. With it in place, a path outside the working directories is refused by Write, by Edit, and by NotebookEdit. Three other things fall outside its coverage, namely hooks, MCP tools, and shell commands. The setting that draws this boundary for the three file tools is named:

```
permissions.blockWritesOutsideWorkingDirectories
```